**Is the EFS beta header automatic when I attach storage to a workspace from an SDK?**

*The Java SDK added the beta header by itself when I registered our bucket for Enterprise Frontier Safeguards, so I assume attaching that bucket to a workspace needs nothing extra either. Correct?*

No. The automatic `anthropic-beta: efs-2026-10-01` header applies to External Storage requests, the Admin API calls on Anthropic's record of your bucket. Attaching or detaching customer-owned storage is a workspace request that sets `inference_data_privacy`, and the SDK leaves the header off those. You have to pass the value `efs-2026-10-01` to the SDK yourself.

Java isn't special here: the Python, TypeScript, C#, Go, PHP, Ruby and Rust SDKs have the same gap. Your credential and `anthropic-version` are still sent for you. Enterprise Frontier Safeguards (EFS) is in beta.